**Can Claude Code cloud sessions run on our own servers?**

*Q: My company likes Claude Code's cloud sessions, but we'd rather have them execute on machines we run ourselves. Is that possible?*

Yes, with a self-hosted environment. A Claude Code self-hosted environment runs cloud sessions on infrastructure that your organization operates. The sessions are executed by runner processes, which your organization deploys on that infrastructure.

Check your plan first. Self-hosted environments are in public beta, and they are offered on the Team and Enterprise plans. If your organization is on one of those two plans, you create an environment, deploy a runner, and route Claude Code cloud sessions to that environment.